`devexpress-reports-core` is a skill in the Dx Reporting plugin from the Claude marketplace. It is for building, changing and fixing DevExpress reports in code, using the XtraReports runtime API on both .NET and .NET Framework. Topics named in its description include `XtraReport` classes, bands, the `XRLabel` and `XRTable` controls, expressions, group totals and page numbers.